**Q: I assumed the Claude Academy connector gives Claude the full text of any page. One lesson came back as just an outline. Is it broken?**

Nothing is broken. The connector's `get_content` tool reads one item by its Academy path or URL, and what it returns depends on the item. Lessons, tutorials, and use cases normally come back in full. A course returns its summary, objectives, and ordered lesson list. The exception is a lesson that is a quiz or is members-only on the site: for those, the connector carries the summary, objectives, and outline but no text. Your lesson is one of these, so follow the link and open it on academy.claude.com.